**Decision guide: using the Data Analyst plugin with or without a warehouse connection**

Anthropic's Data Analyst plugin (`data`, in the repository anthropics/knowledge-work-plugins) supports two ways of working. The choice depends on whether a data warehouse MCP server is connected. An MCP server is the connection that gives the plugin direct access to a data system.

**If a warehouse can be connected, connect it.** The plugin's README recommends this setup for the best experience and gives Snowflake, Databricks, BigQuery or any SQL-compatible database as examples. It lists four things Claude does once connected:

1. It queries the data warehouse directly.
2. It explores schemas and table metadata.
3. It runs analyses end-to-end, with no copy-pasting.
4. It iterates on queries based on their results.

**If no warehouse is connected, supply the data by hand.** The plugin remains usable. The user can paste SQL results or upload CSV/Excel files for analysis and visualization. Another route is to have Claude write SQL queries, run them manually, and hand the results back for Claude to analyze.

**Then pick the slash command that fits the need.** Three of the plugin's commands concern questions, datasets and queries:

- For a data question of any size, from a quick lookup to a full analysis, use `/analyze`.
- To understand a dataset's shape, quality and patterns, use `/explore-data`, which profiles and explores it.
- When the goal is the query itself, use `/write-query`, which writes optimized SQL for the user's dialect with best practices.

The README's example request for `/write-query` states the dialect outright by ending with "We use Snowflake."